**Q: Our authorization server validates the signature and issuer on Claude Tag's federated tokens. Doesn't the console's connection check confirm that we only let our own agents in?**

Not for an authorization server. In Claude Tag's federated agent access, the console's connection check doesn't run for token endpoints, so nothing tests your subject check for you.

Your server must accept only the full subjects of your own agents. At minimum, it must require that the subject start with the **Subject prefix** shown in the **Connect an authorization server** dialog, which has the form `wimse://identity.anthropic.com/org/<your organization ID>/agent/`. Pinning the `iss` and `tenant` claims is the same check as requiring the prefix, so either form meets the minimum.